**Rule of thumb for picking message imports in the Claude API Java SDK?**

I keep guessing at imports until something compiles. Is there an actual rule for which package a message type should come from?

**Answer:** Look at the client path you call, because it decides the package. Calls through `client.messages()` take their types from `com.anthropic.models.messages.*`. Calls through `client.beta().messages()`, the beta endpoint, take theirs from `com.anthropic.models.beta.messages.*`.

The name to watch is `MessageCreateParams`, the request type. Both packages define a class with that name, so import the one that matches your call:

```java
// for client.messages()
import com.anthropic.models.messages.MessageCreateParams;
```

```java
// for client.beta().messages()
import com.anthropic.models.beta.messages.MessageCreateParams;
```

Settle on the path first and write the imports second.